**`Agent` tool input: task fields (Claude Code, Python Agent SDK)**

The `Agent` tool in Claude Code, which launches a new agent, takes two string inputs: `description`, a short 3-5 word description of the task, and `prompt`, the task for the agent to perform. Among its nullable inputs are `subagent_type`, `name`, `run_in_background` and `isolation`. As seen from the Python Agent SDK, these fields have the following shape:

```python
{
    "description": str,
    "prompt": str,
    "subagent_type": str | None,  # type of specialized agent
    "name": str | None,  # name for the spawned agent
    "run_in_background": bool | None,
    "isolation": "worktree" | "remote" | None,  # isolation mode for the agent's changes
}
```